# Design note: building `tools/call` requests in an MCP Streamable HTTP client

This note describes how a client for MCP revision 2026-07-28 prepares tool calls over the Streamable HTTP transport.

**Validate at listing time.** A tool's `inputSchema` may contain `x-mcp-header` annotations, which mark parameters to be copied into `Mcp-Param-{name}` headers. If any annotation violates the protocol's constraints, the client MUST drop that tool from the `tools/list` result, and it SHOULD log a warning with the tool's name and the reason. Only the faulty tool is removed, so the valid ones stay usable.

**Start from the base request.** A call to `get_weather` on a server whose endpoint path is `/mcp` begins this way:

```http
POST /mcp HTTP/1.1
Host: example.com
Content-Type: application/json
Accept: application/json, text/event-stream
MCP-Protocol-Version: 2026-07-28
Mcp-Method: tools/call
Mcp-Name: get_weather
```

The JSON-RPC body sets `"method": "tools/call"`. Its `params` contain `name`, `arguments` and `_meta`, and `_meta` holds `io.modelcontextprotocol/protocolVersion`, `io.modelcontextprotocol/clientInfo` (with `name` and `version`) and `io.modelcontextprotocol/clientCapabilities`.

**Handle `Mcp-Name` in one place.** The header is REQUIRED for `prompts/get` and `resources/read` as well as `tools/call`, and it reflects `params.name` or `params.uri`. A value that is unsafe as a plain ASCII header MUST be sent in the Base64 sentinel format, `=?base64?{Base64EncodedValue}?=`.

**Add parameter headers last.** Suppose the tool `execute_sql` declares `"region": {"type": "string", "x-mcp-header": "Region"}` and is called with `{"region": "us-west1", "query": "SELECT * FROM users"}`. The request then carries `Mcp-Method: tools/call`, `Mcp-Name: execute_sql` and `Mcp-Param-Region: us-west1`. The builder leaves `region` in `arguments` and creates no header for `query`, which is unannotated.